Hillclimbing means repeatedly changing a prompt or configuration and measuring each change on an eval. Claude Platform's eval health checklist attaches a caveat for evals with little headroom, where the baseline already scores around 95% or higher. On such an eval the hillclimb mostly moves cost or latency, since the score has almost nowhere to rise. The checklist still counts that outcome as useful, and asks that the expectation be stated before the hillclimb starts.